"I already have tests," says the hobbyist behind a crossword-clue generator built on Claude. What he has is a loop that feeds thirty answer words into the app and prints the clues to his terminal. Whether a clue is any good is never recorded.

He holds two of the three parts of an eval. For a Claude-powered application, an eval consists of a set of input examples, a way to run the app against each input, and a way to grade each output. The thirty words are the inputs and the loop is the runner. Grading is absent, so two versions of his prompt cannot be compared by score.

The `/claude-api build-eval` command in the claude-api skill works through all three parts. It asks about the grader type and what "good" means for a clue, then waits for his clear approval of both the inputs and the grading method.